Before launching progress reports for a language-learning app, a solo developer asks where Claude's scripts will run and how the app can tell one environment from another.

Programmatic tool calling on the Claude API, in which a supported model such as `claude-sonnet-5-6` calls the app's tools from Python code, uses the same sandboxed containers as the code execution tool. Version `code_execution_20260120` or later is required. Each request gets a new container unless the app reuses an existing one. The response identifies it in the `container` field, together with a timestamp:

```json
"container": {
  "id": "container_xyz789",
  "expires_at": "2026-01-20T14:30:00Z"
}
```

The app should save that `id`, because passing it back on the next request keeps state, and it is mandatory while a programmatic tool call awaits a result. `expires_at` is a shorter rolling value and doesn't report the 30-day limit counted from creation.